**Type annotations for a hand-written browser loop**

*My type checker wants annotations on the messages list and the results list in my browser toolset loop. Which types, and from where?*

Use the beta types, since a manual loop for the beta browser toolset goes through `client.beta.messages.create`. The Anthropic Python SDK exports the two you need from `anthropic.types.beta`:

```python
from anthropic.types.beta import BetaMessageParam, BetaToolResultBlockParam

messages: list[BetaMessageParam] = [{"role": "user", "content": "Open example.com"}]
results: list[BetaToolResultBlockParam] = []
```

The TypeScript SDK keeps them under `Anthropic.Beta`, along with `BetaToolUseBlock`, which narrows the filtered calls:

```typescript
const messages: Anthropic.Beta.BetaMessageParam[] = [
  { role: "user", content: "Open example.com" }
];
const results: Anthropic.Beta.BetaToolResultBlockParam[] = [];
const calls = response.content.filter(
  (block): block is Anthropic.Beta.BetaToolUseBlock =>
    block.type === "tool_use" && block.toolset_name === browser.toolsetName
);
```

In that filter, `response` is Claude's reply and `browser` is your toolset instance.